A local background process (a daemon) with a UI in the browser is the model of a Jupyter notebook, and Anthropic uses that same model for its research app, with one difference: the agent is driving. The app, Claude Science, is a standalone application, and the operating systems it runs on are macOS and Linux.